More detail, clearer structure and more actionable content are the three ways that Claude's financial analysis improves under one prompting change, as described in a reference answer from the Claude Cookbook retrieval augmented generation (RAG) guide. The guide was published in July 2024 and recorded its evaluation with Claude 3 Haiku and Claude 3.5 Sonnet. The baseline for the comparison is a prompt that gives Claude no specific role. The change is giving Claude a role through the system prompt.